The same tasting-note generator runs in two places at a craft brewery: on Google Cloud for the web shop, and on a standalone computer beside the bottling line. The developer would like to stop storing a permanent secret on either one.

Workload Identity Federation (WIF) lets code in CI, on a server, or in a cluster call the Claude API with short-lived tokens, leaving no key to create, copy, or rotate. It has one precondition: an identity provider, meaning a service that gives the workload a signed token saying what it is.

Google Cloud issues such tokens, so the web shop's copy can use WIF once an organization admin sets it up in the Claude Console. The bottling-line computer gives its code no signed identity token, so WIF isn't available there. That copy should use a Developer API key, sent with each request.